**Apart from the feedback entry, segment and group tools, does Unwrap's plugin list anything for docs, support or QA? Trying to see the rest of what's there.**

It does. The tool list for Unwrap, the Claude marketplace plugin for searching and analyzing customer feedback, also includes six names that fall into three pairs. Two mention documentation: `search_documentation` and `read_documentation_article`. Another two are queries, `query_support_iq` and `query_manual_qa`. The remaining pair mentions focus areas, `find_focus_areas` and `review_focus_area`, with the first name plural and the second singular. All six count toward the 24 tools on the listing, which gives their names without further description.